**Safety data, Safety Cases and who must qualify**

End customers (your own customers) who store their own safety data and review their own Safety Cases must be eligible for Enterprise Frontier Safeguards (EFS). In one kind of offering on Claude Platform they are the only ones who must be, and everyone else can be served with EFS as well. That kind is the offering in which your product decides what Claude can be used for by reliably limiting instructions, output, or both: a non-promptable offering. EFS on cloud platforms, Claude Platform on AWS among them, isn't covered by this statement.